**Timeline: how a quality register row fills in**

In the claude-for-manufacturing plugin from Anthropic's claude-plugins-official repository, version 1 of the quality register record contract defines one row per NCR (nonconformance report). Each field is written by the skill that knows it at that moment.

**Stage 1: the NCR is written.** `ncr-writeup` creates the row and fills in the NCR fields and the status. The required `record_key` takes the form `<site>_<ncr_ref>` and serves as the `ArtifactData` document key in `ncrs`. The `status` is one of `blocked`, `awaiting_approval`, `open` or `closed`. If the requirement cannot be located, `requirement_cited` (normally one line giving document and locator) is null and the status is `blocked`. An NCR that is not yet `approved` has the status `awaiting_approval`.

**Stage 2: before any investigation.** A skill never writes a field it does not know yet. It leaves the field null, and the page says *not yet*.

**Stage 3: the 8D is drafted.** `root-cause-capa` adds four investigation fields when it drafts the 8D, the discipline-by-discipline investigation. `eight_d_step` records the last discipline drafted. `leading_cause` gives the top-ranked candidate in one line, labelled as a candidate and never as established. `supplier_caused` records whether the supplier-caused flag was raised. `effectiveness_check_due` receives a date only once one has been committed.

**Stage 4: a rerun.** A second run on the same NCR overwrites the document under the same key. The skill reads the existing row first and carries forward every field it does not own.

**Stage 5: closure.** `ncr-writeup` closes the row on the user's word.